A QA lead reads a vivid, step-by-step attack story in a scan report and asks whether someone really tried it against the application, since that decides whether his team needs to reproduce it.

The scan did not try it. Nothing in a scan by the Claude Security plugin for Claude Code executes the repository's code: no tests are run, no exploit is fired and no proof-of-concept is validated. Every finding is derived from reading the code, including the **Exploit scenario.** walk-through that caught his eye.

The plugin's `report-spec.md`, which governs `CLAUDE-SECURITY-RESULTS.md`, has a rule for this: "Never claim something ran that did not." It tells the report writer to say that findings come from reading rather than implying a demonstration. If the QA lead wants the attack demonstrated, that work is still to be done.